**The skills record in Claude Desktop on 3P**

Claude Desktop on third-party (3P) maintains its own record of the skills that each user creates or uploads. A skill folder that isn't listed in this record gets removed. For administrators, this rules out copying skill folders into a user's skills as a delivery method. The way to deliver skills to users is to put them in a plugin.